**Does chatting in the Claude app eat into my Claude Code usage?**

*I spent the whole morning brainstorming with Claude on my phone, then sat down to code and got a warning in Claude Code pretty fast. Are these connected? And how do I see what's left?*

They are connected. On Pro, Max, and Ultra plans, Claude and Claude Code share their usage limits, so everything you do in either tool counts against the same limits. Your morning on the phone and your coding session drew from one allocation. Warning messages like the one you saw appear as you approach any limit.

To check your remaining allocation, run this inside Claude Code:

```
/status
```